**My reminder stays visible while Claude runs server-side tools, yet it vanishes after one step with my own tools. Why the difference?**

Only a later `user` message clears a turn-scoped system message (`clear_at: "next_user_message"`, in beta in the Claude Messages API with the `mid-conversation-system-clear-at-2026-08-21` header). Assistant turns never clear it. A server-side tool loop adds no user message, and neither does an assistant turn paused with `pause_turn`, so the reminder still renders on that continuation.

Your client-side loop returns `tool_result` blocks in a user message, and that counts. To keep the reminder in view, append it again after each `tool_result` message and leave earlier copies in place. Claude Sonnet 5.5 might ignore a reminder that follows every tool result, so send reminders less often on that model.